Users of a bicycle repair shop's parts advisor want it to check current availability more eagerly, while the owner wants a guarantee that one question never sets off a dozen lookups. The developer wonders whether a single setting does both.

The Claude API's web search tool offers a separate control for each wish. How readily a model such as Claude Opus 5.6 searches is steerable through the system prompt, which can encourage more searching or a preference for direct answers. A line like "Check the web whenever a customer asks about parts availability" serves the users. An enforced limit comes from `max_uses`, set on the tool, which caps how many searches happen in a turn. This Messages API tool entry allows three:

```json
{
  "type": "web_search_20250305",
  "name": "web_search",
  "max_uses": 3
}
```